**Q: Is it true that Claude put a whole frontend into one HTML file in claude.ai because artifacts have to be that way to display?**

That matches Anthropic's account as of November 12, 2025. Artifacts are interactive, editable content, like code or documents, that Claude creates and displays alongside the chat. In the article "Improving frontend design through Skills," which names no Claude model version, Anthropic's authors wrote that Claude, asked for a frontend, just built a single HTML file with CSS and JS. The reason they gave is that Claude understands frontends must be single HTML files to render properly as artifacts. They counted this default as a limit on the quality of frontend artifacts in claude.ai, in addition to the problem of design taste.